**Q: Am I right that the Whimsical plugin for Claude has tools for copying, moving and deleting things, and for comments too, beyond just drawing?**

You are. Six tools on the Whimsical plugin's Claude marketplace listing have "resource" in their names: get_resources, create_resource, copy_resource, move_resource, update_resource and delete_resource. Going by those names, the operations are getting, creating, copying, moving, updating and deleting. Comments have two tools of their own, get_comments and edit_comment. The listing also says that users of the Whimsical plugin can respond to comments without leaving their conversation with Claude. These eight are among the plugin's 24 listed tools.